Translating text between languages or working through customer feedback can involve huge quantities of data without any need for an instant reply. Developers doing such jobs with Claude would otherwise have to run complicated queuing systems and keep watch on rate limits. Anthropic's alternative, announced October 8, 2024, is to hand over a group of queries and leave the processing to Anthropic through the Message Batches API.